Switching models is only one option when an agent's subtasks take too long. A developer already on Claude Haiku 5.5, the model rated Fastest in the current lineup, can still select a different level for the `effort` parameter, rework the shape of the prompt, or stream the output. Together with model choice, these are the techniques that Anthropic groups under the heading Reduce latency.